# Decision Guide: Checking a Zoom Phone Scope String

Granular scopes are the OAuth permission strings that Zoom API endpoints are mapped to. The Zoom plugin for Claude records them in `granular-scopes.md`, under `partner-built/zoom-plugin/skills/oauth/references/` in anthropics/knowledge-work-plugins. The questions below help test a Zoom Phone scope against that file.

**Is the endpoint in Provider Exchange, Provision Templates, Reports or Routing Rules?** If so, the scope ends in `:admin` or `:master`, because the file lists no other form for those groups. Directory backup routing rules are an example: `phone:read:list_routing_rules` lists them, `phone:read:routing_rule` gets one, `phone:write:routing_rule` adds one, `phone:update:routing_rule` changes one and `phone:delete:routing_rule` deletes one, always with a suffix.

**Is it in Recordings or SMS?** Then an unsuffixed scope such as `phone:read:call_recording` is usually listed too, with exceptions to check.

**Is the call "Get call recordings"?** Use `phone:read:list_call_recordings:admin` or `phone:read:list_call_recordings:master`. No other Recordings endpoint lacks a bare form. The similarly named "Get user's recordings" takes `phone:read:list_recordings`, which may be unsuffixed, `:admin` or `:master`.

**Does the app download a transcript?** The scope is `phone:read:recording_transcript`, bare or with `:admin` or `:master`. It is distinct from `phone:read:call_recording`, which covers downloading the recording itself.

**Does the app send a text through "Post SMS message"?** The plugin's reference assigns a read scope here, `phone:read:sms_message` or `phone:read:sms_message:admin`, and shows no `:master` entry. A `:master` form of that scope does appear for "Get SMS by message ID".